Adding ten forgotten test cases to a bulk evaluation that is already submitted cannot be done by editing it. Making a change means canceling what was sent and submitting a fresh batch with the corrected contents. Expect a possible delay, because a cancellation is not always immediate. This applies to every Message Batch, since the Message Batches API does not allow modification after submission.